Picture a coding agent whose executor model asks, in the same turn, to run your test-runner tool and to consult the advisor. The Claude API hands control back before the beta advisor tool has produced any advice. Your application runs its own tool and sends the `tool_result` blocks in the ordinary way, with the advisor tool still included, and the waiting advisor call executes as that request begins. A response in this state ends with `stop_reason: "tool_use"`.